**Questions and answers on failed span deliveries to an Anthropic telemetry destination**

These answers concern OpenTelemetry destinations, the OTLP/HTTP endpoints that receive exported spans, as read by the `anthropic_beta_telemetry_destination` data source of the Anthropic Terraform provider.

*Where are delivery results reported?*
In `delivery_health.traces`. It has three fields: `last_error`, a message describing the most recent failed delivery; `last_error_at`, the time of that failure; and `last_success_at`, the time of the most recent successful delivery.

*What does a null mean?*
Null in `last_error` and `last_error_at` means that no delivery has failed so far. Null in `last_success_at` means that none has succeeded yet.

*`last_error` has a value. Is delivery broken right now?*
Not necessarily. A success leaves `last_error` and `last_error_at` as they were, so an old failure can stay on display. Compare the times: when `last_success_at` is the later one, at least one delivery has worked since the failure.

*Could the message and its timestamp refer to different failures?*
No. The pair always changes together.

*Will the message show what the endpoint replied?*
It never includes the endpoint's response body. Header values, network addresses and TLS details are excluded as well.

*The API has disabled the destination. How is it enabled again?*
The provider's documentation says to use the Console or the API. Running `terraform apply -replace` also produces an enabled destination, but the old destination is deleted before the new one is created. If the API refuses the replacement, export stops.